**The History list on a task's detail page**

The **History** list appears on the detail page of each scheduled task in Claude Code Desktop and has a row per run. Clicking a run's row opens the session which that run started. Inside the session you can see what Claude did, review the changes, and respond to permission prompts.